A translation agency's link from Claude to its terminology database runs on a main server and one added later. After fixing a wrong identifier, the developer wonders whether to reuse the existing token, and whether to update both servers now.

The answer depends on the correct tunnel's page in claude.ai. If a Claude Enterprise MCP tunnel install's connect token is listed there, no new one is stored. If it's missing, the developer asks an Owner (Owner or Primary Owner) for a connect token from that page and stores it, which on Docker Compose means `data/connect-token`.

Timing differs by host. The first host stores its token during the credentials stage, before deployment. An added host waits until a later step of the correction calls for it. For research preview tunnels, these steps apply only on release 3.0.0 or later.